A publishing assistant receives a results report as a Word file with long web addresses pasted as plain text and no list of references at the back. She wants to know what to fix. The earnings-analysis skill's best-practices guide, in the earnings-reviewer plugin of Anthropic's anthropics/financial-services repository, marks hyperlinks as critical.

All URLs must be clickable hyperlinks with meaningful display text and blue, underlined formatting, and no raw URLs may appear anywhere. Links are tested so that Ctrl+Click opens the correct page. SEC filings link to the EDGAR viewer, and the release, transcript, presentation and prior quarter materials are linked as well.

The report ends with a part titled "Sources & References". It lists all earnings materials with dates and clickable links, includes prior period references, and lists consensus data sources even when subscription data has no link.